**Adoption gates for on-demand compaction on the Claude API**

Pass a project through these four gates in order before writing code. On-demand compaction is a Messages API beta (`compact-2026-09-04`): your application picks the moment, sends the `compaction` parameter, and continues from a signed summary block.

**Gate 1: Is the model listed?** The Claude API supports the feature on select models:

- Haiku: Claude Haiku 5.5
- Sonnet: Claude Sonnet 4.6, 5, 5.5, 5.6
- Opus: Claude Opus 4.6, 4.7, 4.8, 5, 5.5, 5.6
- Fable: Claude Fable 5, 5.1, 5.2
- Mythos: Claude Mythos 5, 5.1, 5.2, Claude Mythos Preview

**Gate 2: Does the conversation live in a message thread?** If so, stop here, since threads don't support on-demand compaction. A thread does accept one form of threshold compaction on the Claude API, and likewise on Claude Platform on AWS and Claude in Microsoft Foundry.

**Gate 3: Do your requests send `context_management`?** Threshold compaction and context editing are set through that field, and a request can't hold both it and `compaction`. Once a signed block is in `messages`, threshold compaction (`compact_20260112`) can't run on that request either.

**Gate 4: Is the basic loop enough?** The plain version swaps the conversation for a summary. Two variations change that, separately or together. Compaction that keeps recent turns leaves the last turns word for word. Compaction in the background lets the conversation go on while the summary is being written. If you adopt either one and also send thinking blocks back, the rules for compaction and preserved thinking apply to your design.